A PDF lands in the inbox of an IP specialist at a software company: another business claims that her employer's product name infringes its mark and demands that it stop. Her boss wants a summary of the choices.

Receive mode of the cease-desist skill, in the ip-legal plugin of Anthropic's anthropics/claude-for-legal repository, is built for the defending side. The skill tells Claude to ask for the incoming letter, either as a file path or as pasted text. Claude then assesses the letter, identifies exposure, presents options and writes a triage memo, an options memo that carries a recommendation. If warranted, it routes the issue to matter creation.

She can supply the path up front:

```
/ip-legal:cease-desist --receive ~/Downloads/incoming-cd-acme.pdf
```

The memo, like every output of the plugin, is a draft for attorney review.